**Why an early `*` in a Bash rule is reported differently across Claude Code versions**

Silence about an allow rule like `Bash(git -C * status *)` was normal on Claude Code releases older than v2.1.246, which took such rules without comment. On releases from v2.1.246 up to but not including v2.1.305, an interactive session wrote the complete message to stderr, where newer ones display a short row under the startup banner. The message in question is the warning that a `Bash` allow rule "has a wildcard before the rest of the command".